**If I add our internal plugin in claude.ai organization settings, can people outside the company find it? I assumed anything uploaded to Claude ends up in some public catalog.**

It won't. When a Team or Enterprise organization adds its own plugin through organization settings on claude.ai, that plugin stays private to the organization. Your members receive it on their claude.ai accounts, where chat and Cowork use it, and adding it this way does not list it publicly. Public listing is a different process: you publish the plugin to the directory. So choose by goal. To distribute a plugin to your own members only, add it in organization settings. To make it publicly listed, publish it to the directory as a separate step.